**`.github/workflows/workflow-hardening.yml` in anthropics/claude-code**

`.github/workflows/workflow-hardening.yml` is a check in the anthropics/claude-code repository. It examines jobs that run the Claude Code action or mention `ANTHROPIC_FEDERATION_RULE_ID`, and fails when one breaks either the egress-firewall runner protection (`runs-on: ubuntu-24.04-firewall`) or the auto permission mode protection (`--permission-mode auto`). It also fails when the network allow list, `.github/egress-firewall.yaml`, is missing, is empty, is not `mode: enforce`, or names a host with `*`. A job that calls Claude another way is invisible to it, so the repository's `CLAUDE.md` says to check new workflows by hand too.